**Five mistaken beliefs about Claude Haiku 5.5, corrected**

*"The fastest model doesn't think unless I switch thinking on."* On Claude Haiku 5.5 (`claude-haiku-5-5`), adaptive thinking is already active by default. Adaptive means that the model judges for itself whether to think and at what length.

*"I should set `temperature` for a classifier."* Requests to Claude Haiku 5.5 should carry none of the three sampling parameters. Leave out `temperature`, leave out `top_p`, and leave out `top_k`.

*"128K output tokens is the ceiling everywhere."* That figure is the limit of the synchronous Messages API. On the Message Batches API, Claude Haiku 5.5 can write as many as 300k output tokens, provided that the beta header `output-300k-2026-03-24` is sent. Both conditions matter: the feature is in beta, and the larger limit belongs to the Message Batches API.

*"Any repeated prompt can be cached, however short."* Prompt caching, which bills reads of a cached prompt at a lower rate than ordinary input, has a floor. For Claude Haiku 5.5 the shortest cacheable prompt is 512 tokens, so a 300-token prompt falls below it.

*"Its knowledge stops in June 2026, so it must be a superseded model."* Knowledge cutoff and lifecycle status are separate facts. The reliable knowledge cutoff of Claude Haiku 5.5 is Jun 2026, which marks the date through which its knowledge is most extensive and reliable. Its status is "Active (latest)".